Nobody at a small event-ticketing firm wants to create a certificate authority (CA) by hand just to reach the seating-plan server from claude.ai.

With an MCP tunnel in Claude Enterprise, the stack's setup component can create the CA and the proxy's server certificate. It adds the CA with an Owner's setup token through the tunnel certificate API, which is in beta. The CA key then sits in the deployment. In Docker Compose the component is the `setup` service, shown here without its shared hardening line:

```yaml
setup:
  image: ${PROXY_IMAGE:?}
  entrypoint: ["/setup"]
  command:
    - init
    - --api-url=https://api.anthropic.com
    - --output=dir:/data
    - --transport=relay
    - --tunnel-id=${TUNNEL_ID:?}
    - --tunnel-domain=${TUNNEL_DOMAIN:?}
    - --skip-token
    - --register-ca
  volumes:
    - ./data:/data
  profiles: ["setup"]
```

The service uses the same image as the proxy, `PROXY_IMAGE`, with `/setup` as its entrypoint. It belongs to the `setup` profile, mounts `./data` at `/data`, and takes the tunnel ID and domain from `.env`.